One Python script can serve both admins who hold an Admin API key and admins who signed in with `ant auth login --profile admin --scope org:admin`: use the key if there is one, and the saved OAuth profile if not. The Claude Cookbook's Admin API notebook of August 26, 2026 set up its Anthropic SDK client this way, reading the key from a `.env` file entry called `ANTHROPIC_ADMIN_API_KEY`.

```python
load_dotenv()
ADMIN_KEY = os.getenv("ANTHROPIC_ADMIN_API_KEY")
PROFILE = os.getenv("ANTHROPIC_PROFILE", "admin")
client = (
    anthropic.Anthropic(api_key=ADMIN_KEY)
    if ADMIN_KEY
    else anthropic.Anthropic(profile=PROFILE)
)
```

`PROFILE` holds the name that was given to `--profile` at login.